Keeping the wording of recent turns and keeping their thinking are separate questions when a Claude API history is summarized. The wording can survive under any approach, including a developer's own summarizer and compaction at a token threshold, which pauses after compacting for the turns to be reinserted. On models with preserved thinking, neither of those two lets the kept turns retain their thinking. The approach that does, subject to specific conditions, is compaction on demand. It is in beta, as is the threshold kind.